An operations engineer at a city-transit app looks at the trace for a Ruby job that condenses rider-reported issues into a morning digest. She can see the job's own steps, and she wants the Claude work to appear beneath the step that triggered it, so one trace tells the whole story.

With OpenTelemetry tracing, Claude API spans connect to an application's traces through nesting. A span is a timed record of one operation. Calling the Anthropic Ruby SDK from inside one of the application's own spans gives three layers: her span contains the SDK span, and the SDK span contains the API span.

```ruby
tracer.in_span("summarize_issues") do
  # ... send the session event ...
end
```

`tracer` is the application's OpenTelemetry tracer. The SDK call goes inside the block; for a session event, that is `client.beta.sessions.events.send_`.